Mei maintains an MCP server for a library catalogue. She wants a librarian who types "Dic" into an author field to know that there are 57 matching authors, although her server sends only the first few. Her workaround was to append a fake suggestion reading "…and 54 more", which users sometimes selected by accident.

The Model Context Protocol 2026-07-28 schema has a field for that count. In the `CompleteResult` that a server returns for a `completion/complete` request, the optional number `completion.total` is the total number of completion options available. It is allowed to be larger than the number of strings actually sent in `completion.values`, so Mei can drop the fake entry:

```json
{
  "resultType": "complete",
  "completion": {
    "values": ["Dickens", "Dickinson", "Dick"],
    "total": 57
  }
}
```